**Q: I'm new to Anthropic's ai-governance-legal plugin. To run the regulation gap check, I have to paste in the whole text of the law, right?**

No. Pasting regulatory text is only one of three kinds of input that the reg-gap-analysis skill accepts. You can also give it the name of a regulation or attach a document. The skill's argument hint reads `[regulation name, or paste regulatory text, or attach a document]`. A call that uses a name looks like this:

```
/ai-governance-legal:reg-gap-analysis "EU AI Act high-risk provisions"
```

The part before the colon is the plugin, from the anthropics/claude-for-legal repository, and the part after it is the skill. The quoted string identifies the regulation to compare against your current AI governance posture.